List Users and Get User are the two `GET` endpoints in the Claude platform's beta organization Users API. List Users lists the members of the organization. Get User narrows the request to a single person: it retrieves the member whose user ID is placed in the `user_id` path segment.

```
GET /v1/organizations/users            # List Users
GET /v1/organizations/users/{user_id}  # Get User
```